The Claude widget is added through the Android home screen on devices with Android 8.0 Oreo and above. The steps are:

1. Touch and hold an empty area of the home screen.
2. Tap "Widgets".
3. Find and tap "Claude".
4. Drag the widget to the desired location.
5. Release to place it.

Once placed, the widget shows buttons for chat, camera and voice dictation.